`AllowedHosts`, `AllowPackageManagers` and `AllowMcpServers` are optional settings for a limited-network environment in Claude Managed Agents (beta), which the C# SDK represents with `BetaLimitedNetworkParams`. Set any of them only if the job needs it. An environment whose job needs none of the three is configured with an empty object:

```csharp
Config = new BetaCloudConfigParams { Networking = new BetaLimitedNetworkParams() },
```

That line belongs in the argument to `client.Beta.Environments.Create`.